**Where usage from users without a team appears**

Users who were in no team on a given UTC day still show up when token usage is broken out by team. Get Token Usage By Dimension, a beta Claude API endpoint at `GET /v1/organizations/analytics/usage`, gathers their usage into one unassigned row instead of dropping it. Teams here are RBAC groups, and the breakdown is requested with `group_by[]=rbac_group_id`. The unassigned row can be recognized because its `group.rbac_group_id` is null, while named teams carry `rbac_group_...` IDs. Organizations that have HIPAA readiness enabled cannot call the endpoint.